**How many tokens does a PDF page use in the Claude API?**

*Trying to size a 40-page PDF. Is it enough to count the words?*

No, the word count covers only part of it. A PDF's token count depends on two things: the total text extracted and the number of pages. Each page is delivered to Claude as both extracted text and an image, so it carries a text token cost and an image token cost.

For text, expect typically 1,500–3,000 tokens per page, depending on how dense the content is. At that range, 40 pages come to roughly 60,000–120,000 text tokens. The page images add to that figure, at up to 1,568 visual tokens each.